A help desk technician gets three tickets about things colleagues built in Claude: one person cannot share a report with the entire company, another cannot email an invitation to a freelancer, and a third cannot tell who is looking at her page.

Each ticket maps to a flag in the Compliance API's effective organization settings, returned by `GET /v1/compliance/organizations/{organization_id}/settings`:

- `artifact_organization_wide_sharing_enabled` ("Organization-wide sharing"): whether members can share artifacts with the whole organization.
- `artifact_outside_organization_invites_enabled` ("Email invitations outside your organization"): whether members can invite people outside the organization to an artifact by email. A separate setting controls invitations within the parent organization.
- `artifact_presence_enabled` ("Viewer activity"): whether people can see who is viewing an artifact.

If a flag is true and the problem persists, he should remember that limits from a member's role are not reflected in this response.